**Q: Meeting notes, emails, the financial plan: where does Claude's advisor prep get those?**

In Anthropic's Claude for Financial Advisors plugin, the `pre-meeting` skill assigns each to named systems. Meeting notes come from Zocks, a meeting-intelligence tool, or from the CRM. Recent correspondence comes from Gmail or Outlook. The household's plan snapshot comes from the planning platform, MoneyGuide. Beyond client records, the skill also researches the topics the meeting will cover, using a connected research platform; Capital Group is the example it gives. These inputs feed the review prep document along with CRM, portfolio, custodial and estate data.